**Q: A colleague told me listing plugin marketplaces in the Claude API fails unless I send a beta header. Still true?**

The beta header is optional on that endpoint. `GET /v1/organizations/plugin_marketplaces` accepts `anthropic-beta: ce-plugins-2026-09-01`, so requests that already include it are fine, but nothing requires it. The catch is that a request leaving it out has to send the `anthropic-version` header.

This request omits the beta header and supplies the version header:

```bash
curl https://api.anthropic.com/v1/organizations/plugin_marketplaces \
    -H 'anthropic-version: 2026-10-21' \
    -H "Authorization: Bearer $ANTHROPIC_API_KEY"
```

If you strip the beta header from an existing script, check that `anthropic-version` is there. Headers don't change eligibility: the Plugins API serves only Claude Enterprise organizations, and excludes those with HIPAA readiness enabled.